Farmers' market vendors use a small inventory app whose two developers want short review comments with no second tool to trim them. Their prompt to Claude Sonnet 5 says "mention only important problems," and they cannot predict which bugs will make the cut.

Having Claude Sonnet 5 filter its own findings in a single pass is a workable design, but the reporting threshold has to be concrete. A qualitative term like "important" leaves the bar undefined, and Claude Sonnet 5 might leave out findings it determines to be below that bar. An example of a concrete threshold:

```text
report any bugs that could cause incorrect behavior, a test failure, or a misleading result; only omit nits like pure style or naming preferences.
```

Under this wording, a stock count that displays a misleading total belongs in the report, while a preference about a variable's name is left out. The developers replace their sentence with this one and keep their single call.